**Backslashes in Claude Code plugin component paths**

A backslash anywhere in a component path causes Claude Code on macOS and Linux to reject that path, even when it stays inside the plugin. Components declared with backslash paths therefore load on Windows only. On the other two platforms the path shows up as a `path escapes plugin directory` error and the plugin loads without the component. Write component paths with forward slashes:

```text
./commands/deploy.md
```